`gateway` is the `egress.mode` value for self-hosted Claude Managed Agents sandboxes on Kubernetes whose commands need only certain hosts. List those hosts and no others, because code in a sandbox can send data to any listed host that accepts uploads, a Git host for example. Keep `api.anthropic.com` off the list. These sandboxes don't need it, and code carrying a Developer API key of its own could send data out through it.